The `voice` object in the Claude Code user settings file configures voice dictation directly, as an alternative to running the `/voice` command. Its `enabled` field turns dictation on, and `mode` selects the recording mode. Voice dictation persists across sessions. The following example enables it in tap mode, where one tap starts recording and a second tap sends:

```json
{
  "voice": {
    "enabled": true,
    "mode": "tap"
  }
}
```